An image maintainer builds a sandbox image that runs as an ordinary user. Inside the running sandbox, a help file that should explain how to request more network access is absent, and the logs say nothing.

The openshell-policy project in anthropics/claude-quickstarts saw this on NVIDIA OpenShell 0.1.2. In a sandbox made from a non-root image (user 1000), the policy advisor guide, `/etc/openshell/skills/policy_advisor.md`, existed in neither the workload container nor the supervisor container. The project's explanation is that `install_static_skills()` writes under `/` of whichever process runs it. Under the docker driver the workload ran non-root with no capabilities, so it could not create `/etc/openshell`, and no error was logged. The project expected the guide, along with `AGENTS.md`, to be present in the workload.